**I've been looking at the Mergify plugin in the Claude marketplace, and my impression is that it only handles merge queues. We also use stacked PRs and fight with flaky tests, so would it be any use for those?**

Your impression is too narrow, because merge queues are just one of five areas that the Mergify plugin's skills for the Mergify CLI cover. Its marketplace listing also names stacked pull requests, merge protections, Mergify configuration, and Test Insights, the area that deals with flaky tests and quarantine. Both of your other needs are therefore on the list: stacked PRs appear by name, and flaky tests fall under Test Insights. All five areas are managed directly from the terminal.